**Our scroll view requests 10 rows first, then 50 per fetch. Will the Managed Agents cursor reject that?**

*I'm nervous because an earlier experiment with changing parameters got me an error.*

No, that pattern is allowed. On Claude Managed Agents (beta) list endpoints, `limit`, the maximum number of items per page, can differ from one paginated request to the next, and so can filters. You keep passing the cursor as usual:

```
GET /v1/sessions?limit=10
GET /v1/sessions?limit=50&page=<next_page from the first response>
```

Check whether your earlier experiment touched `order`, the `asc`/`desc` sort setting on endpoints that support sorting. It is the single parameter locked to the cursor: each cursor encodes the `order` that produced it, and reusing it with a different one returns 400.